**Python 3.10 minimum in the `anthropic` Python SDK 1.x**

Python 3.10 is the oldest interpreter version that the `anthropic` Python SDK 1.x supports. A project upgrading from 0.x therefore has more to review than its dependency pin. If its declared minimum Python version (its Python floor) is below 3.10, that floor has to rise, and the CI matrix may list versions that 1.x no longer accepts. Propose those changes as a separate hunk, because the project owner decides them. Move the `anthropic` requirement to 1.x in the project's existing pin style and regenerate the lockfile as part of the same upgrade.